Replying to a host about what to expect on the dessert table does not require leaving the Claude conversation. The user asks Claude to answer the thread, and Claude sends the reply in addition to having read the earlier messages. This works on a Mac in Claude for Desktop, once the user has installed the extension named "Read and Send iMessages".